After an update meant to connect a second MCP server, a Claude Managed Agents agent has only the new server and the original is gone. The request to `POST /v1/agents/{id}` sent an `mcp_servers` array with a single entry, and that array became the complete list. The fix is to send both servers together. Tools and skills behave identically: adding one tool means resending the existing tools with it. All three array fields, `tools`, `mcp_servers` and `skills`, are replaced wholesale on update.